For a podcast hosting service, a developer submits a group of episode transcripts to Claude to get show notes. Her PHP script then sleeps for a fixed period and assumes that the work is done, which is only a guess. The Message Batches API, which processes many message requests submitted as one batch, reports a status that replaces the guess. In the Claude API PHP SDK she polls `$client->messages->batches->retrieve($batch->id)` until `processingStatus === 'ended'`.

```php
do {
    sleep(30); // interval chosen by the application
    $current = $client->messages->batches->retrieve($batch->id);
} while ($current->processingStatus !== 'ended');
```

Here `$batch` is the object returned by `$client->messages->batches->create()`. Once the status reads `'ended'`, she moves on to reading the show notes with `$client->messages->batches->resultsStream($batch->id)`.